**What details about the infringer does the ip-legal cease-desist skill need?**

Step 2 of send mode in the cease-desist skill (Anthropic's claude-for-legal repository, ip-legal plugin) asks you to describe the infringing conduct in specifics rather than adjectives. It asks five things. Who is doing it: an entity name, an individual or a platform handle. What is accused: the mark, the copy or the product, with samples attached or described. Where it happens: a website URL, marketplace listing, physical retail or social media. Since when: the date first observed and the earliest use you can document. Finally, the evidence: screenshots, receipts, a watch-service hit or customer confusion reports.